Three different needs lead to three different places in Anthropic's Compliance API. For the current results of the security controls Anthropic recommends, look to Security posture. For the person behind a settings change and its time, query the Activity Feed, bearing in mind that most settings, though not every one, produce events when changed. For the values that apply to a linked organization right now, read live with nothing snapshotted, call Get effective organization settings at `GET /v1/compliance/organizations/{org_uuid}/settings`.